Ross McNairn, CEO of the legal technology company Wordsmith, said that Claude is trusted by lawyers "because of how seriously they take the ethical components." In Anthropic's case study on Wordsmith, he also said that Claude's trustworthy brand made it "a much easier sell." The case study describes that brand as critical for risk-conscious legal departments, beyond Claude's technical performance.